Reliable records of Anthropic staff viewing an organization's Claude Platform content begin on the enablement date, possibly after a delay of as much as 2 hours. Older content that is still retained may trigger events if someone accesses it, though no guarantee applies to material written before that date. These timing rules hold whether the feature, Access Transparency, was turned on for a whole organization or for a workspace.